**Listing the versions of a skill in the Claude API**

A skill in the Claude API can have versions, and the List Skill Versions endpoint reports them for one skill at a time. The request is a `GET` to `/v1/skills/{skill_id}/versions`.

The skill is chosen by the path parameter `skill_id`, a string that uniquely identifies it. A value such as `skill_01JAbcdefghijklmnopqrstuvw` shows what an ID can look like, but the format and length of IDs may change over time, so that shape is not a fixed pattern.

Two request headers are accepted, and both are optional strings: `anthropic-version` and `anthropic-workspace-id`.

The response is an object with two members. The first, `data`, is an array of `SkillVersion` objects. The second, `next_page`, is either a string token for fetching the following page of results or `null` when no results remain. An example of a 200 response, with placeholder text in some fields, looks like this:

```json
{
  "data": [
    {
      "id": "id",
      "created_at": "2024-10-30T23:58:27.427722Z",
      "description": "description",
      "name": "name",
      "skill_id": "skill_01JAbcdefghijklmnopqrstuvw",
      "type": "skill_version"
    }
  ],
  "next_page": "next_page"
}
```

The single entry in this example carries six fields. It has an `id`, a `created_at` timestamp, a `description` and a `name`, along with a `skill_id` and a `type` whose value is `"skill_version"`.